**Q: I'd like to get better at writing prompts in general, beyond things particular to Claude. Is there anything for that?**

There is a blog post on best practices for prompt engineering that covers general prompt engineering craft beyond Claude-specific techniques. You can read it here:

https://claude.com/blog/best-practices-for-prompt-engineering

The similar titles can be confusing, so keep it separate from the Claude docs page "Prompting best practices". That docs page is the living reference for Claude prompting techniques and includes model-specific tuning guidance for Claude's latest models. Pick the blog post for the broader craft you asked about, and go to the docs page when you are tuning a prompt for Claude.